**Q: Minimal JSON to connect an MCP server to a Claude Managed Agents agent?**

Declare the MCP (Model Context Protocol) server in `mcp_servers`, then grant access to its tools with an `mcp_toolset`:

```json
{
  "mcp_servers": [
    { "type": "url", "name": "linear", "url": "https://mcp.linear.app/mcp" }
  ],
  "tools": [
    { "type": "mcp_toolset", "mcp_server_name": "linear" }
  ]
}
```

All three server fields are required. `type` is `"url"`, `name` must be unique, and `url` is the server's endpoint, which uses Streamable HTTP transport. The toolset points at the server by name, so `mcp_server_name` repeats the `name` you chose, here `linear`. Credentials are not part of this definition; they live in a vault attached to the session.